`pia-generation`, the Privacy Impact Assessment (PIA) skill in the privacy-legal plugin of anthropics/claude-for-legal, covers the case where its search for earlier work comes up empty. It tells Claude to state the result explicitly: "No prior triage or PIA on this activity in outputs folder; this is a cold start". The statement lets the reviewing attorney know that the check ran and found nothing to reconcile.